**Biography of a PNG: from sandbox command to signed download on the Claude API**

Follow one image, `sales.png`, that Claude draws with the code execution tool, the feature that runs Bash commands and file operations in a sandboxed container.

*Birth.* A `bash_code_execution` call runs a plotting script. Like every such call, it starts with a fresh, empty directory exposed as `$OUTPUT_DIR`. The command copies `sales.png` to the top level of that directory.

*Capture.* When the command finishes, the top-level files in `$OUTPUT_DIR` are collected, and the result's `content` list gains a `file_id` entry for the image.

*Download.* The application fetches that ID through the Files API. PNG is a supported format, so on the Claude API the download carries C2PA Content Credentials. The developer added nothing to the request or to the response handling to obtain them.

*New passenger.* The credential is a cryptographically signed manifest placed in the file's metadata. It names Anthropic as issuer, includes a timestamp, and states the action: "Claude provided this file at the request of a user and may have created or modified the file contents." The developer, the organization and the request do not appear in it.

*Same picture, different bytes.* The chart looks exactly as it did in the container. The manifest makes the file a few kilobytes larger, so size and checksum no longer match the container's copy.

*Later life.* Anyone can inspect the credential with a C2PA-compatible tool, for example the open-source c2patool command-line utility. If a colleague converts the image to another format, re-encodes it, strips its metadata or takes a screenshot, the credential is lost. Such an unsigned copy still began as Claude's output, which is why a missing credential does not rule Claude out.